**Worked example: how Cainex corrects a medical coding agent**

Cainex reads medical records and generates the codes that direct hospital billing, combining agents with deterministic checks. Co-founder and CTO Uriah Israel explained the stakes in Anthropic's Claude Code guide for startups (August 2026): "In medical coding, a wrong code isn't a typo. It's a billing and compliance event. That one fact governs how we build." He described the loop as follows.

1. **Process and audit.** An agent processes a batch. Auditors review the output in an internal app, where they see both the codes and the model's reasoning and comment on each. Everything is versioned and auditable.
2. **Read the corrections.** Claude Code pulls the original predictions, corrections and comments straight from the database. Every correction is tagged by kind of code, such as diagnosis or procedure, so Claude Code can go to the guidance that governs it.
3. **Revise.** Claude Code finds the part of the agent's instructions that produced the mistake and rewrites it, or writes new guidance for a genuinely new case. Changes are made against versioned instructions and tested on the records that failed. The enforced rule is "fix the principle, not the example."
4. **Back-test.** A record can have more than one acceptable coding, so a string match will not do. The check pairs semantic matching against accepted sets with a judge asking, "Is this a real error or just a different valid path," and Claude Code adds its own comparisons.
5. **Report.** The candidate change runs across a golden set (verified question-answer pairs used to check an agent's accuracy) plus random samples, and regressions surface before anything ships. Engineers receive suggested edits, unresolved records and open questions.

Israel said this leaves engineers the genuinely hard cases rather than the mechanical 80%.